# The Rust SDK for the Claude API: An Overview

Anthropic announced on December 16, 2026, that a Rust SDK for the Claude API had become available in public beta. An SDK, or software development kit, is a library that lets a program call a service through the conventions of its own programming language. With this one, developers can build with Claude in Rust.

The announcement put typed requests and responses first. A request sent to Claude and the response that comes back are both represented as types in Rust code.

Typing is one of six capabilities that Anthropic listed for the beta. The Rust SDK also supports these five:

- **Streaming**, in which a response arrives in pieces as it is produced.
- **Structured outputs**, in which a response follows a defined shape.
- **Retries**, in which a failed request is attempted again.
- **Pagination**, in which a long list of results is read page by page.
- **Tracing with OpenTelemetry**, which records the path of requests for observation.

Public beta status comes with a warning about stability. Until the Rust SDK reaches version 1.0, a minor release may include breaking changes. A breaking change is one that can stop existing code from working until that code is updated. A minor version bump of the Rust SDK therefore carries no promise of compatibility during the period before 1.0.